How can you tell that a Claude Platform user profile, the record for one end customer, was really deleted? There are two signals. The normal one is a response that echoes the profile's ID and carries `"type": "user_profile_deleted"`. The other appears after trouble: if the delete came back with a server error, retry, and treat a `404` on that retry as proof that the original request went through. Both signals come from the endpoint `DELETE /v1/user_profiles/{id}`.